**Before and after launch: two uses of the same Agent Skill evaluation suite**

An evaluation suite for an Agent Skill on Claude Platform is a small set of test queries supplied by the Skill's author. Enterprises should require 3–5 representative queries for each Skill, spread over three kinds of case: the Skill should trigger, it should not trigger, or the situation is ambiguous. The suite runs on the models that the organization uses (Haiku, Sonnet, Opus), as effectiveness varies among them.

| | Before deployment | After deployment |
| --- | --- | --- |
| Role | Approval gate | Detection of drift and regressions |
| Timing | Required ahead of any production use | Rerun periodically |
| Reason | Incorrect triggering, conflicts with other Skills, or poor instructions can degrade agent performance | Workflows and models evolve |
| Companion activities | Gates for triggering accuracy, isolation behavior, coexistence, instruction following, and output quality | Tracking usage patterns and collecting user feedback |

Triggering accuracy shows how the two uses connect. The dimension measures whether a Skill activates for the right queries while staying inactive for unrelated ones. Imagine a spreadsheet Skill whose suite includes the should-not-trigger query "What do you make of the trend in my budget spreadsheet?" If the Skill activates on it before launch, it is responding to the mere mention of a spreadsheet when the user just wants to discuss data, and the gate stays closed.

Suppose instead that the Skill passes and ships, and a rerun months later shows it activating on that query. Trigger accuracy has declined, and the prescribed response is an update to the Skill's description or instructions.